**Data-model note: storing `span.outcome_evaluation_end` from Claude Managed Agents**

We are adding a table with one row per grading pass. In Claude Managed Agents (beta), an outcome pairs a task with a rubric, and a separate grader emits this event each time it finishes scoring an iteration:

```json
{
  "type": "span.outcome_evaluation_end",
  "id": "sevt_01jkl...",
  "outcome_evaluation_start_id": "sevt_01def...",
  "outcome_id": "outc_01a...",
  "result": "satisfied",
  "explanation": "All 12 criteria met: ...",
  "iteration": 0,
  "usage": { "input_tokens": 2400, "output_tokens": 350, "cache_creation_input_tokens": 0, "cache_read_input_tokens": 1800 },
  "processed_at": "2026-03-25T14:03:00Z"
}
```

Most fields map directly to columns, with `usage` flattened into four token counts. Two columns need a rule.

**`iteration` starts at zero.** The matching `span.outcome_evaluation_start` event carries `outcome_id` and the same 0-indexed counter. The sample above, with `"iteration": 0` and `"result": "satisfied"`, is an outcome that passed on the grader's first look. A constraint requiring a positive number would reject it, so the column allows zero.

**`outcome_evaluation_start_id` cannot be a mandatory foreign key.** It normally holds the ID of the start event. However, a `user.interrupt` that reaches an active outcome produces an end event with `result: "interrupted"` regardless of whether grading had begun. When it had not, the field is an empty string instead of an event ID. Our loader tests for `""` first, stores NULL, and skips the join.

One gap is expected in the data. An interrupt sent while the session is paused at its session budget is accepted and ignored, so it creates no `interrupted` row.